Real-time fraud detection is a struggle to implement on batch-processing systems, which is the difficulty Anthropic attributes to financial services organizations carrying technical debt. In healthcare, siloed databases leave providers unable to meet interoperability mandates. In retail, legacy architectures were never designed to support the customer data protection requirements that retailers face. These three industry examples of what technical debt causes come from Anthropic's guide, The Code Modernization Playbook.